**Speeding up large legal summarization jobs on the Claude API**

*Looping over 1,000 long agreements, one request at a time. Too slow. Fix?*

Send the API calls in parallel. For a long document with a large number of tokens, generating a summary through the Claude API might take up to a minute, and a sequential loop adds those waits together across the whole collection. Running requests in parallel lets a large set of summaries finish in a reasonable timeframe.

There is a ceiling on how far you can take this. Anthropic's rate limits determine the maximum number of API calls that can be performed in parallel, so check them when deciding how many of your 1,000 agreements to submit at once.